**Claude Code won't let me use a model and mentions data retention. A colleague got something about data sharing. Same problem?**

They are related but distinct. Data settings can block a model in Claude Code, and each of three messages points somewhere different:

- `In order to access this model, your organization or workspace must have data retention enabled`: resolve this by switching to a model that is available under ZDR (zero data retention).
- `data retention mode ... is not available for this model`: this concerns data retention on Amazon Bedrock.
- `Access to this model requires data sharing to be enabled`: this concerns data sharing on Agent Platform.

Your colleague's message is therefore an Agent Platform matter. For yours, compare the wording with the first two to see whether to switch models or look at Bedrock data retention.